Before each release, Rafael starts a small demo server built on his Model Context Protocol (MCP) SDK and clicks through its features by hand. He would like a repeatable check that other SDKs are measured by too.

The simplified conformance testing in SEP-1730, the MCP SDK tiering proposal created on 2025-10-29, described that setup. Each SDK has an Example Server, similar to the Everything Server in the `modelcontextprotocol/servers` repository. A Conformance Test Client holding the test cases then runs against it. Example cases were:

- executing a "hello world" tool
- getting a prompt
- getting a completion
- getting a resource template
- receiving notifications

Under this design, Rafael's part is the Example Server; once it exists, the Conformance Test Client is run against it. The proposal is Final and preserved as a historical record, and the current specification is authoritative.